Change `inference.thinking_binding` from its default in two cases on a self-hosted Claude Managed Agents server. The setting controls the `thinking.block_binding` field and the `thinking-binding-controls-2026-08-01` beta, which help a model keep its earlier reasoning. First, with the `gateway` provider, where the default is `false`, turn it on if your model gateway forwards both the field and the beta. Second, turn it off if turns fail because the provider or the gateway refuses them. Not every refusal fails a turn: after some, the server resends the call without the field and the beta.